A user may be unable to switch Claude Desktop to your Enterprise Admin Console organization on a particular computer login after using the app signed in to another Claude Enterprise organization. That outcome arises when the other organization blocks other accounts and yours has no such block on. A device that's on your configuration already isn't moved off it; it stays until the user switches away or signs out. In the admin console, this block is the **Block other accounts after a member signs in** switch.